An email from IT tells the recruiting team that Claude has been rolled out for their presentations. Two recruiters open PowerPoint, one on a Mac and one on a Windows PC, and neither knows where to click. The Mac user follows her colleague's directions and ends up in the wrong menu.

Once an admin has deployed Claude for PowerPoint, the add-in that brings Claude into PowerPoint on Pro, Max, Team, and Enterprise plans, each user activates it, and the path differs by platform. On Mac, it is Tools, then Add-ins. On Windows, it is Home, then Add-ins. After activating the Claude add-in, each recruiter signs in and can start working. If the add-in is absent, one possible reason is that the organization has disabled "Let users access the Office Store", which an admin can work around by deploying with a manifest XML file.